The office manager at a landscaping company pays for a Team plan and has a dozen coworkers who open Claude, type a request and never touch the settings. She wants to know which model is answering them.

Anthropic addressed this in an article dated November 12, 2026, titled "Using Claude Opus 5.5 as your daily driver for knowledge work." It said that Claude Opus 5.5 had become the default model in Claude on four kinds of plan: Pro, Max, Ultra, and Team. Her Team plan is on that list, so as of that date Opus 5.5 was its default. The same article recommended leaving Opus 5.5 selected for knowledge work, which it described as research, analysis, and writing or producing memos, reports, spreadsheets, and decks.